Invoices that need to become an organized spreadsheet with calculations can be uploaded to Claude, which produces the spreadsheet. The same applies to meeting notes that should become a formatted document and to a PDF report that should become PowerPoint slides. Anthropic grouped these three examples under "Cross-format work" on September 9, 2025, as one of the uses of Claude's file creation feature.